# Troubleshooting: a Claude Code subagent runs on an unexpected model

**Check first.** Run `/tasks` in Claude Code v2.1.242 or later. The row for the subagent names its model and, when one is set for that subagent, its effort level. Then compare with the causes below.

**The subagent has `model: opus` but matches the main conversation's Opus version.** A model alias normally selects the version it points to. A family alias such as `opus`, given in the `model` field or the per-invocation parameter, behaves differently when the parent conversation already runs a model from that family: the subagent takes the parent's model. With the main conversation on `claude-opus-4-7`, `model: opus` also gives `claude-opus-4-7`. Fix: put a full model ID in the `model` field.

**The `opus` alias resolves to the parent's model on another provider.** Claude Code may be unable to identify the parent model's family, as with an Amazon Bedrock ARN it can't look up. The subagent then runs on the parent's model. Only the `opus` alias on a provider other than the Anthropic API is affected. Fix: set `ANTHROPIC_DEFAULT_OPUS_MODEL` to choose the Opus version.

**A notice says the model was replaced.** An `availableModels` allowlist in your settings blocked the requested model. For a top-level subagent in an interactive session, the notice names both the requested model and its replacement. For any subagent other than `web-fetch`, the replacement is the first of these that applies:

1. The newest permitted version in the family, when a family alias was blocked and the provider supports this substitution.
2. The model in `CLAUDE_CODE_SUBAGENT_MODEL`, if set, under the same rules.
3. The main conversation's model, or the spawning subagent's model for a nested subagent.

Fix: replace the blocked value with one the allowlist permits.